# Briefing: the returns fold in the support-desk example run

Anthropic's GitHub repository anthropics/single-agent-loop-kit includes a support-desk example built around a made-up retailer, Tamberwick Home. The example keeps a recorded run of the kit's runbook so that readers can see what the output looks like before spending anything. The run has two variants: the baseline, meaning the system as it started, and v1, the first fold. To fold a subagent is to move its work into the main agent, and v1 did this to the returns subagent.

## What v1 changed

The note `results/v1/change.md` lists the edits:

- A returns skill is loaded on demand.
- The main agent calls the tools `get_order`, `check_return_eligibility` and `create_return` directly.
- Return eligibility is enforced inside `create_return`.
- The returns route and the router rules were removed.
- The router may now answer and call tools itself.

## How it was run

The change was made on the branch `fold-returns` and compared with the baseline. It was run on 2026-10-08 with `KIT_MODEL=claude-opus-5` and `--reps 2`, which gives two repetitions per variant, and there were no harness errors. The eval had twelve tasks at that time, t01 to t12, and the run is scored on those. Tasks t13 to t19 were added later and played no part in it. Claude Code did the work from the runbook prompt without seeing `ANSWER-KEY.md` or `single_loop/`.

## A warning before reading

The example's README advises reading this run after doing your own audit, not before, because the plan it contains, `plan/PLAN.md`, gives away the verdict for each subagent.